**Q: My understanding is that a service account listed by `anthropic_service_accounts` has one of only two org roles, admin or developer. True?**

True. In the Anthropic Terraform provider, each entry in the `items` list of the `anthropic_service_accounts` data source has an `organization_role` attribute, a read-only String holding the service account's org-level role. Its available values are "admin" and "developer". You can use it to pick out one group:

```hcl
data "anthropic_service_accounts" "all" {}

output "admin_accounts" {
  value = [
    for sa in data.anthropic_service_accounts.all.items : sa.name
    if sa.organization_role == "admin"
  ]
}
```

Changing the comparison to "developer" lists the other group.